Subscription arguments in SEP-3415, the Model Context Protocol (MCP) Events extension created 2026-10-05, are simple key-value pairs that a client supplies along with the event name when it subscribes. The extension includes no CEL, no JSONPath and no complex predicate language for them; a rich query language is out of scope for this revision. Each server decides what its arguments mean and describes them through the `inputSchema` of the event type.